AES-256 disk encryption at the infrastructure level is what protects stored Claude Code data when the model provider is the Anthropic API; other providers have their own arrangements for data at rest. An organization that wants nothing persisted on the server side needs Zero Data Retention. Qualified Claude for Enterprise accounts can get it for Claude Code through their account team, which confirms eligibility first, because the standard Enterprise plan does not include it.